**What's agentic coding, as Anthropic explains it to founders?**

In "The founder's playbook: Building an AI-native startup", agentic coding means that a founder describes what they want to build in plain language and directs AI to generate, test, debug and refactor a production-grade codebase. Anthropic says this happens at the speed and scale of a full engineering team, and sums it up as "the engineer who's always available, never blocked." The playbook contrasts this with the earlier options. Building software used to require a technical co-founder, a contract dev shop, or a runway long enough to hire an engineering team before a line of production code had been written.